# Questions about the PagerDuty credential in Claude Tag

Claude Tag is used by mentioning `@Claude` in a channel, and its PagerDuty connector is the admin-configured link between Claude and PagerDuty. Teams often ask how the credential behind that link is handled.

**Whose PagerDuty access does Claude use when I ask about an incident?**
Its own. Claude connects with the credential saved in the connector, not with the credential of the person asking. With it, Claude can read incidents and on-call schedules in every channel where the connector is on.

**What should we generate in PagerDuty?**
Generate a general-access read-only API key. Creating one takes the PagerDuty Admin or Account Owner role.

**Is there a reason to prefer read-only?**
A read-write key allows Claude to acknowledge and resolve incidents as well. A team that uses one should turn the connector on only in a private incident channel.

**Where is the key applied to Claude's requests?**
That job belongs to the Agent Proxy, which injects the credential at the network boundary. The injection happens outside the sandbox.

**How do we know the connection works?**
Start a new thread in a channel where the connector is on and send:

```text
@Claude what can you access from this channel?
```

When the connector is live, the list in the reply includes PagerDuty.